# Questions and answers: Agent SDK hooks as checkpoints

Hooks in the Claude Agent SDK are callbacks that run on agent events. Several events sit at points where application code can decide, answer or enforce something.

**Which event handles a tool call that is waiting on permission?**
`PermissionRequest`. It fires when a tool call needs a permission decision, and custom permission handling belongs there. It is the only event on this page that both the Python and TypeScript SDKs provide.

**An MCP server asks for user input in the middle of a task. Can code answer it?**
Yes, in TypeScript. Such a request is called an elicitation, and the `Elicitation` hook fires on it so that a callback can respond programmatically.

**What if a person answers, and the application wants to check the answer?**
`ElicitationResult` (TypeScript-only) fires when a user responds to an MCP elicitation. The callback can modify or block the response before it goes back to the server.

**Can a command be blocked from direct invocation?**
The TypeScript `UserPromptExpansion` hook does this. It runs when a command typed by the user, or an MCP prompt, expands into a prompt that hasn't yet reached Claude. It can also add context when someone types a skill. A skill that Claude invokes by itself doesn't trigger it.

**How are rules for tasks enforced?**
Two TypeScript-only events apply. `TaskCreated` fires when the `TaskCreate` tool creates a task and can enforce naming conventions. `TaskCompleted` fires when a task is marked completed and can require passing tests before the task closes.

**Is there a signal for a teammate with nothing to do?**
`TeammateIdle`, again TypeScript-only, fires when a teammate becomes idle, for reassigning work or sending a notice.